The Claude Console's **User profiles** page lets you copy the ID of the profile that covers your whole application under Enterprise Frontier Safeguards (EFS) on Claude Platform. It comes into play when the application had no approved user profile and you answered No to the Console's question about end users with EFS selected. The profile created or selected by that answer is marked as non-promptable, and it still awaits Anthropic's approval after you copy the ID.